**Q: I ran a bunch of throwaway experiments with dynamic workflows last month and never cleaned up. Are those conversations still around?**

Yes, if you haven't deleted them. In Claude Managed Agents, sessions are stateful resources, and their transcripts persist until you delete them. That holds for sessions that use dynamic workflows, the beta feature that lets an agent write a program to run many agents and start runs of it. An experiment being over doesn't remove its transcript, so the cleanup is yours to do. On the related data-handling point, Managed Agents is not eligible for zero data retention (ZDR), except for self-hosted Managed Agents under Legacy ZDR.